Priya handles operations for a small logistics firm whose servers and services all live in Microsoft's cloud. Her team has started using Claude, and she wants to know whether there is an add-on that connects it to that cloud, so that resource work and deployments can happen in the same place as the rest of their Claude use.

The add-on she is looking for is Azure Skills, a plugin listed in the Claude plugin marketplace at claude.com/marketplace/plugins/azure-skills. Its listing describes it as a "Microsoft Azure MCP integration for cloud resource management, deployments, and Azure services." Those three areas match what Priya asked about: managing cloud resources, handling deployments and working with Azure services. To look at it, she opens that marketplace address, where the Azure Skills listing carries the description and an install option.